**Do I really have to type `/remote-control` every time I start Claude Code?**

*I'm new to this and keep forgetting, then I can't reach the session from my phone.*

No. Claude Code can connect every interactive session to Remote Control, the feature that lets you continue a local session from a phone or browser. Inside Claude Code, run:

```
/config
```

Find **Enable Remote Control for all sessions** and choose one of three values. `on` connects each interactive session as it starts. `off` switches auto-connect off in your user settings. `default` clears your own choice so that a default applies.

The VS Code extension has an option with the same name in the Settings section of its command menu, and the Desktop app has its own auto-connect setting too.